After letting Claude write to his project folder on a Linux cluster, a physicist is puzzled. Code in the chat saves files there without trouble, but a large job sent to the cluster's queue can't write to the same folder.

He connected the cluster to Claude Science with remote control, where code runs in a sandbox that limits which files and sites it can reach. On a Linux machine connected this way, he can allow file changes for every chat, by changing **File access** from **Read-only** to **Read and write**, or for one folder in one chat. Neither choice extends to Slurm batch jobs, the queued jobs that Claude submits to the cluster's scheduler. Slurm batch jobs in the sandbox can still only read these folders.

He should therefore treat that folder as input only for any sandboxed Slurm batch job, whichever permission he granted.